**I'm new to running Cowork for my team, and I'd love an alert when calls to Claude start failing. Is there anything in the telemetry I can hook into?**

Yes, alert on the `api_error` event. Cowork's OpenTelemetry export, available on Team and Enterprise plans, logs one when an API request to Claude fails. On top of the standard attributes such as `session.id`, the event carries `event.timestamp` and `event.sequence` for timing and ordering, `model` for the model used, `error` for the error message, and `status_code`.

It also includes `duration_ms`, the request duration in milliseconds, and `speed`, which is `"fast"` or `"normal"`. For retried requests, `attempt` gives the attempt number, so you can see which try a failure belongs to.